Before approving a new workload on the company's Redis server, a database administrator asks the agent team a simple question: which commands will your code send when it saves a conversation and when it reads one back?

The team uses the reference `RedisSessionStore` from the Claude Agent SDK for Python, an example implementation of the `SessionStore` protocol for mirroring session transcripts. Writing happens in `append()`. Each call is an `RPUSH` onto the transcript list plus an index update, and both go in a single `MULTI`. Reading happens in `load()`, which is `LRANGE 0 -1` and so fetches the whole list.

Two cautions belong in the review. The lists are unbounded, and Redis eviction silently drops session data unless `maxmemory-policy noeviction` is set or a dedicated DB is used. The adapter is also reference code, not maintained for production, and should be load-tested under the expected throughput.